Before writing any client code, Nadia wants to watch from her terminal what happens inside one thread of her inventory agent's session. She has an API key, a session ID and a thread ID.

One curl command to Stream Session Thread Events is enough. This beta Managed Agents endpoint of the Claude API streams a single thread's events as server-sent events. With the three values exported as `ANTHROPIC_API_KEY`, `SESSION_ID` and `THREAD_ID`, she runs:

```bash
curl https://api.anthropic.com/v1/sessions/$SESSION_ID/threads/$THREAD_ID/stream \
    -H 'anthropic-version: 2026-10-21' \
    -H 'anthropic-beta: managed-agents-2026-04-01' \
    -H "Authorization: Bearer $ANTHROPIC_API_KEY"
```

The host is `api.anthropic.com`. The `anthropic-version` header is `2026-10-21`, the `anthropic-beta` header is `managed-agents-2026-04-01`, and the key travels as a Bearer token in `Authorization`. Claude Platform on AWS and Google Cloud (Anthropic managed) use other hosts and credentials.